**`BetaScreenshotResult` is sent as you built it**

`BetaScreenshotResult` is the value that `screenshot` and `zoom` return in a driver for the beta computer toolset in Anthropic's Python and TypeScript SDKs. The SDK never reads or resizes the image inside it. If that image exceeds the model's limits, the Claude API rejects it and the run ends, so scale every screenshot and every `zoom` image in your driver before returning it. Long runs add a further constraint: a single request can come to hold more than 20 images, and at that point the API applies a stricter limit to each one.